Two hours into a run, a game developer sees his agent polishing a menu screen when the save system matters more. He wants to change its direction and keep the session, and he also wants a way to freeze it completely.

The repository anthropics/cwc-long-running-agents includes two operator-control hooks for intervening mid-stream, and both are driven by files at the project root.

The first is `hooks/steer.sh`. It surfaces the contents of `STEER.md` to the agent once and then clears the file. He writes his new instruction in `STEER.md`, and the run is redirected without restarting.

The second is `hooks/kill-switch.sh`. It halts every tool call while an `AGENT_STOP` file exists, and he can create that file with `touch AGENT_STOP`.

The hooks load when `claude` is run from the directory containing `.claude/`, and they are not loaded from a subdirectory.